A logistics company lets staff ask Claude about shipments through an internal MCP (Model Context Protocol) server. Everything runs through one machine in the data center, and when that machine reboots for patches, the shipment tools go dark until it returns.

In Claude Enterprise, one MCP tunnel can run on several clusters or hosts. Each cluster or host gets its own install of the tunnel stack, and all of them serve the same tunnel. With a second install in place, the tunnel keeps serving when one cluster or host stops.

The same arrangement covers a move. When the company retires the old machine, it adds an install on the replacement first and then removes the old install. Staying up through an outage and relocating the tunnel are the two reasons to run several installs.